**A web search request that stops partway: what gets charged**

Say a Claude API request is billed to a linked customer through Claude Platform OAuth linked billing (beta). Claude completes a turn, a web search follows, and the reply that comes next is cut off because the organization's credit ran out. The customer is charged for the turn that finished before the search, while the interrupted reply costs nobody anything. This rule covers any finished step of a request whose reply is cut by `linked_organization_billing_unavailable`.